The new projects experience adds a second meaning to 403 on Claude Compliance API deletes. On a project in that experience, a project delete or a file delete can be refused by organization settings, a case unrelated to the key's scopes. Such a response usually carries an error code, which the Compliance API places in `error.details.error_code` when one is present. A client should not assume that every 403 from these deletes is a missing scope.